# How to Prepare a Study with the Remesh Connector for Claude

The Remesh connector links Claude to a workspace on Remesh, a platform for research conversations with real participants. These steps follow the "Design and launch" work described in its Claude marketplace listing and pair each step with the listed tools whose names fit it.

**1. Confirm access.** A Remesh subscription is required. Permissions come from the user's Remesh account, so only the workspaces and conversations which that account can access will be visible.

**2. Start from the objective.** The connector supports turning a research objective into a discussion guide. Its tools include `continue_auto_dg_flow` and `create_conversation`.

**3. Build and refine the questions.** Several tools are named for the sections and messages of a conversation. For adding material, there are `create_sections` and `create_conversation_messages`. For copying, the list offers `duplicate_conversation`, `duplicate_section`, and `duplicate_message`. For removal, it has `delete_section` and `delete_message`.

**4. Recruit a targeted audience.** Two tools carry "audience" in their names: `estimate_audience_count` and `apply_recruit_audience`.

**5. Schedule the conversation.** Scheduling is the last item that the listing places under design and launch.

If a conversation that a colleague mentioned does not show up through the connector, the permissions of the user's own Remesh account are one thing to check, because the connector shows only what that account is able to access.